A backup load can fail, and a self-hosted Claude Managed Agents restore is arranged so that such a failure leaves the current database intact. The operator begins by stopping clients, along with every worker that the operator started. The backup then goes into a separate database, named after the current one with a suffix added: `<database>_restored`.